Picking a model, watching the cloud browser at work, and taking control of that browser are three things users can't do in Claude Duet while it is a research preview on Pro, Max, and Ultra plans. The browser in question is the one Claude Duet uses for sites without a connector. How much effort goes into a job is Claude Duet's decision, and the model behind it is fixed: Claude Opus 5.5.